**True or false: Claude Managed Agents in the C# SDK**

Decide on each statement, then read the explanation. All of them concern the beta Managed Agents API.

**"A call to `client.Beta.Sessions.Create` needs a beta header added by hand."**
False. Managed Agents methods, including those on `client.Beta.Agents` and `client.Beta.Environments`, set their own beta header.

**"The model, system prompt and tools are given when the agent is created."**
True. They are properties of the request to `client.Beta.Agents.Create`:

```csharp
var agent = await client.Beta.Agents.Create(new()
{
    Name = "Coding Assistant",
    Model = new BetaManagedAgentsModelConfigParams { ID = "claude-opus-5-6" },
    System = "You are a helpful coding assistant.",
    Tools = [toolset],
});
```

The variable `toolset` holds a `BetaManagedAgentsAgentToolset20260401Params`, the object that configures the agent toolset.

**"Every custom tool waits for approval before it runs."**
False. A custom tool, declared with `BetaManagedAgentsCustomToolParams`, needs no approval by default. The exception is a custom tool whose own `PermissionPolicy` has been set.

**"A file uploaded through the Files API is mounted by naming it in the session request."**
True. The request passed to `client.Beta.Sessions.Create` accepts a `Resources` list, and a file entry identifies the upload by ID:

```csharp
Resources = [new BetaManagedAgentsFileResourceParams { FileID = meta.ID }]
```

In this line `meta` is the metadata of the uploaded file and `meta.ID` is that file's ID. The upload happens first, and the session that should see the file lists it at creation.